A memory that the agent deleted can survive in its store even though the same self-hosted Claude Managed Agents session's new and edited files arrived safely. That pattern comes from a teardown that uploads files and clears the store directories but transmits no deletions; only a deletion already applied by a previous sync sticks. The worker runs this kind of teardown in two cases: when you stop it gracefully during a session, and when you stop the session's work item. The feature is in beta.